# Worked Example: An seo-ai-visibility Audit Report

The seo-ai-visibility skill in Anthropic's Small Business plugin audits any public website without a connector, and its audit checklist fixes the shape of the report: five findings go in the body and the rest go in an appendix. The checklist illustrates this with a sample for a made-up business:

```
Okonkwo Mechanical — Search and AI Visibility Audit
Crawled 2026-07-27 · 14 pages · okonkwomechanical.com

The one-line version: the site reads fine to people, but AI crawlers are
blocked by a line in robots.txt and there's no structured data anywhere, so
assistants can't confirm basic facts about the business.

Fix these five, in order:

1. robots.txt blocks GPTBot and ClaudeBot        High impact · 10 minutes
2. No schema.org markup on any page              High impact · 1 hour
3. Service area says "tri-state" — no towns      High impact · 30 minutes
4. Google Business Profile hours are wrong       High impact · 15 minutes
5. No llms.txt                                   Medium impact · 20 minutes

Nine more findings in the appendix, none urgent.

What I could not check: the customer portal at /account is behind a login.
```

The sample opens with a one-line summary and then orders five fixes, each with an impact level and a time estimate. All four high-impact items precede the medium one, in keeping with the rule to rank by impact first. High impact means a finding blocks discovery entirely or states something false about the business; medium means it reduces how well a page performs or how accurately it is understood; low means a real improvement with no urgency.

Item five reflects the checklist's view that `/llms.txt` is usually absent and that its absence is a finding. The last line discloses what could not be checked, and Claude is told to name anything unreachable, with a 404 on a page linked from the main menu treated as a finding.

The report carries no overall score. The checklist's reasoning is that one number invites comparison to a competitor's number that does not exist and hides which fix matters.